A man in Ohio hears that a clothing brand he likes now has an online helper that suggests outfits, and he wonders whether it covers menswear and whether he can use it where he lives. The helper is J.Crew's Style Advisor, an AI stylist on JCrew.com built with Claude. When it launched on November 12, 2026, Style Advisor was available for both women's and men's styles, and it was available in the U.S. That means he could use it for men's clothing from Ohio at launch. A friend of his living abroad would fall outside the launch market, since the U.S. was the stated area of availability on that date.